"Models are like the car engine, and we're building the entire car around it ourselves." The comparison describes how Replit relates to Claude, the model underneath its coding agent, and it was made by Michele Catasta, who is President and Head of AI at Replit. Catasta holds that model power is the deciding factor in lowering the barrier of entry to coding, and that the agent needs "a high IQ level." Anthropic's customer case study records these remarks.